**Q: I assumed all the failures particular to External Storage activation were 400s, so my handler only inspects the error code on that status. Is that safe?**

It misses two. The Claude API's beta Activate External Storage method returns `sandbox_egress_restricted` with HTTP status 403 and `authorization_check_unavailable` with HTTP status 503. Both values show up in the same place as the 400 codes, the `error.details.error_code` field of the response body.

Extend your handler so it reads `error.details.error_code` on 403 and 503 responses too. Six of the method's specific codes do use status 400, which makes eight in total with these two. Apart from those eight, the method can also return the Claude API's general HTTP errors.